**Supplying an existing OAuth client when adding an MCP server from JSON**

When you already hold OAuth credentials for a remote HTTP MCP server, Claude Code can take them at the moment the server is added. The client ID and callback port belong in an `oauth` object inside the configuration, as `clientId` and `callbackPort`, and `--client-secret` is appended after the closing quote. The command that combines these pieces is `claude mcp add-json`:

```bash
claude mcp add-json my-server '{"type":"http","url":"https://mcp.example.com/mcp","oauth":{"clientId":"your-client-id","callbackPort":8080}}' --client-secret
```